**Organization-wide view of prompt caching in Claude Code**

An administrator who wants to see how well prompt caching performs for everyone using Claude Code needs more than one developer's session summary. The useful data is the number of tokens each user and each session read from the cache and the number they wrote to it as cache creation. Claude Code makes those per-user and per-session counts available through its OpenTelemetry exporter.